Claude powers the analysis inside Hebbia, the financial services AI platform. According to Hebbia's Claude Marketplace listing, this lets a team work through large volumes of documents and data both quickly and carefully. The same listing says that everything stays grounded in the customer firm's own data, documents, and knowledge.